Before clearing out an abandoned prototype's Claude Code data, a cautious student wants to know whether he'll get a chance to back out once he presses Enter.

He will. Running the purge command with a project path prints the full deletion plan first:

```bash
claude purge ~/work/my-repo
```

One confirmation follows, in this form:

```text
Delete 3 item(s) for /home/user/work/my-repo from this computer? This can't be undone. [y/N]
```

Claude Code deletes only if he answers `y`. If he can't remember where the prototype lived, he can run `claude purge` with no path and pick the project from an interactive list. A path that matches no stored state, such as a mistyped one, makes the command print an error and exit with status 1.